A recruiting firm's operations lead, Tobias, finished a new version of the firm's Claude plugin on a branch called `interview-templates` and told recruiters to try it. They opened chat and Cowork and saw the old behavior.

The firm, on a Team plan, distributes the plugin through organization settings on claude.ai, a route that Enterprise plans have too. That route uses organization sync, which reads only the default branch of the plugin's repository. Work on any other branch doesn't reach members. A second condition also applies: members get the new version only after the marketplace syncs, the marketplace being the repository that lists the plugin in `.claude-plugin/marketplace.json`.

Tobias merges his branch into the default branch. If **Sync automatically** is on, that push triggers the sync. Otherwise an Owner selects **Re-sync** in organization settings.